`thinking` set to `{"type": "adaptive"}` enables adaptive thinking in a Claude API request, letting Claude determine whether to reason and for how long. In the Anthropic Python SDK it is an argument to `client.messages.create`:

```python
thinking={"type": "adaptive"},
```

The setting matters on a model that answers without thinking unless asked. Models that think by default accept the identical request.